A business school lecturer wants a short quotation to open a class on where companies first put AI to work: in support functions, or with the staff who make the core decisions.

Peter Nolan, Head of Asset and Wealth Management at Anthropic, drew that contrast about T. Rowe Price. When the global investment management firm and Anthropic announced the expansion of Claude on September 10, 2026, he said: "Most enterprise AI deployments start with the back office. T. Rowe Price started with the people who pick the securities." The claim about most deployments is Nolan's own view and should be attributed to him. At T. Rowe Price, the portfolio managers and analysts he had in mind were working with Claude and Claude Cowork on fundamental research as of the announcement.